**Q: Why can't a registry question be answered with a database query? Examples, please.**

Anthropic's April 8, 2026 article on Carta Healthcare says the questions that clinical registry abstractors answer aren't simple lookups, and it gives two examples. The first is "what was the most recent glucose before the procedure?" Answering it requires knowing the exact procedure start time and then finding a lab value that precedes it. The second is "Was aspirin prescribed at discharge?" Here the abstractor, the trained person who turns patient records into registry data, has to distinguish a medication ordered for the patient to take home from one administered during the hospital stay.